**My admin registered `http://127.0.0.1:8123/callback` for our self-hosted Claude Managed Agents login app. Why the port, and do I have to do something about it?**

Some identity providers require the port to appear in the redirect URI. For those, the administrator registers a URI with a fixed port in place of the usual `http://127.0.0.1/callback`, and port 8123 is the one yours chose.

Your part is to pass the matching flag. Add `-listen 127.0.0.1:8123` to your `cma-server-admin login` command, so the address in the flag agrees with the registered URI. To see which other flags `login` offers, add `-h`:

```bash
./cma-server-admin login -h
```

Run it from the top of the extracted archive, as with the normal login.